Finding a regional Medicare policy and reading it in full are handled by separate tools in the CMS Coverage MCP connector. Such policies come from Medicare Administrative Contractors and are known as Local Coverage Determinations, or LCDs. A search with state or contractor filters is the job of `cms_search_lcds`, while the policy text, HCPC codes, ICD-10 codes and related documents come from `cms_lcd_details`. Both appear in the tool reference of Anthropic's Prior Authorization Review Skill.